A question about organic Google Search clicks, impressions, click-through rate (CTR) or average position calls for Google Search Console data. One about a website's or app's sessions, users, new users, engagement or conversions/key events calls for Google Analytics 4 (GA4) data. The Windsor.ai for Organic Traffic plugin in the Claude marketplace has a skill for each: `google-search-console` for the search figures and `google-analytics-4` for the GA4 figures.